A GitHub issue is the channel for reporting problems in anthropics/k12-teacher-skills, the repository of agent skills included with Claude for Teachers. When the issue is a bug report, the repository's CONTRIBUTING.md asks for five things: steps to reproduce, expected behavior, actual behavior, environment details, and relevant logs or error messages.